**Q:** So IT told us memory migration is on for our move to Claude Enterprise. I've got months of notes Claude kept about my work in Claude Desktop on Bedrock. Do I get to pick which ones come along, and where do they end up?

**A:** You don't choose or review them first. With memory migration turned on by Anthropic and `importThirdPartyHistoryIntoOrgUUID` deployed on your computer, Claude copies word for word the memory notes it kept for you in Claude (third-party), your Bedrock setup, plus the project memory of migrated projects. The copies go into Claude Enterprise on the same computer, as your memory there and as each migrated project's memory. Tasks in Claude Enterprise can read the copied notes, so their content can reach Anthropic with those tasks.